**Am I right that Autosheet can work on a Google Sheet that a colleague created, provided I'm able to edit it?**

Yes. Autosheet, the plugin that lets Claude run a spreadsheet agent in Google Sheets, works with any spreadsheet you can edit, so the stated condition is edit access. Authentication goes through OAuth, an authorization method in which you grant an application access to your account's resources. In this case you grant access to your own Google Sheets. After that, you give Claude a prompt and the URL or ID of the spreadsheet, and Autosheet launches its agent on that file and returns the result.